`create_stream()` is the method to use in the Claude API Rust SDK whenever `max_tokens` is above 21,333. The reason lies with its non-streaming counterpart: with the default timeout, `create()` fails for such a request before anything is sent.

```rust
let params = params.max_tokens(64000);
let mut stream = client.messages().create_stream(params).accumulate().await?;
let message = stream.final_message().await?;
```

As the code shows, streaming a large request does not force the program to process events. Adding `accumulate()` and awaiting `final_message()` returns the complete message.